`"metadata_only"` is the default value of `traces.content_mode` when a Claude API telemetry destination is created, and an update that sends `null` sets it too. The `content_mode` setting decides what the spans exported to the OpenTelemetry collector contain. In this mode they carry identifiers, timing, status, token counts and similar metadata. Prompt text, completion text, and tool inputs and outputs are left out.

```json
{ "traces": { "content_mode": "metadata_only" } }
```